**Q: Why bother with RAG? I can extract all the text from my document and paste it into the prompt, and Claude will take any length, right?**

Pasting everything in is a real option, and it is the simple alternative to Retrieval Augmented Generation (RAG). You extract all the text from the document and put it directly into the prompt along with the user's question. The document portion of such a prompt looks like this:

```
Answer the user's question about the financial document.

<financial_document>
(the full text of the report)
</financial_document>
```

The assumption about length is wrong, though. Claude has a hard limit on how much text it can process, so your document might be too long to fit. RAG addresses this by including only the sections relevant to each question instead of the whole document.